**Whose permissions apply when Claude works in JupiterOne?**

When Claude queries an asset graph, evaluates a detection rule or builds a dashboard on a user's behalf in JupiterOne, the permissions that apply are that user's existing JupiterOne user permissions. This holds for every action, according to the Claude marketplace listing for the JupiterOne connector, the integration that gives natural-language access to JupiterOne's security and IT asset graph.